A security lead named Tomás has to present scan results to his engineering director, who will ask why anyone should believe an AI's own rating of how serious and how certain its findings are.

The Claude Security plugin for Claude Code puts limits on both ratings. A finding cannot claim more confidence than its verification earned. Verification here means independent verifiers trying to disprove each candidate from the code. Severity has a cap too: once two of the verifiers who confirmed a finding have rated it, the finding cannot claim a higher severity than they support. Finally, the record of how thoroughly a run was verified is computed in code rather than asserted by the model that produced the findings. Tomás can tell the director that the report's account of its own rigor is one that can be checked.